An advisor likes how clearly her brief explains a retired couple's private-fund positions and thinks about pasting two paragraphs into an email to them. The brief came from the `/alts-brief` skill in Anthropic's Claude for Financial Advisors plugin, and that skill describes its own output as "an advisor-facing prep document, not pre-cleared client communication". It is written to prepare the advisor for a meeting. For that reason, if any part of the brief will be shared with the client directly, the skill tells Claude to recommend running it through `/compliance` first. The condition is any part, so her two paragraphs qualify just as the whole document would. Following the recommendation, she would put the excerpt through `/compliance` before it goes to the couple.